**Background processes in a `spawn-runner` hook**

The `spawn-runner` hook is the executable that the orchestrator runs to start on-demand runners in a Claude Code self-hosted environment, a public beta feature on Team and Enterprise plans. When the hook leaves a process running in the background, it should send that process's output to a file that the hook's user is able to create. The redirect goes on the command that starts the process, ahead of any `&`. Here `your-background-command` stands in for the real command:

```bash
your-background-command >> "$HOME/claude-runner.log" 2>&1 &
```